**Q: I got `provider_not_allowed` registering Cloud Storage with Anthropic. I figure trying another region will sort it out?**

A different region won't help with that code. When the Admin API rejects a request to register a Google Cloud bucket for customer-owned storage in Enterprise Frontier Safeguards (beta), `error.details.error_code` holds the cause. `provider_not_allowed` means that customer-owned storage on Google Cloud Storage isn't available for your organization, and the next step is to contact your Anthropic account team.

The region problem has its own code, `unsupported_region`. You can fix that one yourself by resending the request with `us-east5` or another region that the **Connect storage** dialog in the Claude Console lists.